**Answering several tool calls from one pause**

Suppose a Claude API response stops with three tool calls made by a script that `claude-opus-5-6` is running in a code execution container. The client runs all three tools and puts the three outputs in the same user message, leaving none for a separate message. Should the script stop again afterward, the client handles the next set the same way. This is the reply rule of programmatic tool calling (code execution version `code_execution_20260120` onward): each pause gets one user message containing a `tool_result` block per pending call.